Choosing between two mail services for a ski-resort booking platform, an engineer notes that one accepts connections only on port 465, while the other offers STARTTLS on port 587. The alerts will come from self-hosted Claude Managed Agents.

The second service is the one that fits. The Managed Agents server needs an SMTP server that offers STARTTLS, and it connects only that way; setting `mail.port` to `465` stops it from starting. The SMTP server must also present a certificate that the Managed Agents server trusts. That certificate can come from your own certificate authority, provided the server is configured to trust it.

Network access is the remaining check. The Managed Agents server has to reach the SMTP server directly, on port 587 unless a different port is set in `mail.port`.